**Q: I'm new to administering Claude Desktop on 3P. Where do I actually put the settings? Is it MDM only?**

No, MDM is one of three standard routes. Claude Desktop on 3P (third-party) is controlled by managed-configuration keys, and by default a key can be set in an MDM (mobile device management) profile, set in the local configuration file, or returned from a bootstrap server. That default has exceptions: a label on an individual key's reference entry can say otherwise, so check the key before choosing a route.

Admin Console deployments are marked separately. A key that also works there carries an "Admin Console" badge. For example, `inferenceProvider` has the badge, while `inferenceFoundryApiKey` does not.